Claude Opus 4.8 plays the fallback model in Anthropic's worked example of refusal pricing on Claude Platform, answering a request that Claude Opus 5.5 declined. Its retry has two line items in USD. Input of 20,000 tokens at $5 per million comes to $0.10, and output of 1,000 tokens at $25 per million comes to $0.025. Together they make $0.125. The example assumes that the input counts as the same number of tokens on both models.